**Date range filter for Bedrock Managed Agents sessions? Are the ends included?**

You choose whether each end is included. The beta Amazon Bedrock List Sessions endpoint, `GET /anthropic/v1/sessions`, has four optional query parameters for creation time, each taking a date-time string:

- `created_at[gt]`: created after the time, exclusive
- `created_at[gte]`: created at or after the time, inclusive
- `created_at[lt]`: created before the time, exclusive
- `created_at[lte]`: created at or before the time, inclusive

For example, sessions created from March 15, 2026 onward, counting midnight itself:

```
GET /anthropic/v1/sessions?created_at[gte]=2026-03-15T00:00:00Z
```

Swapping in `created_at[gt]` would drop a session created at exactly that instant.